Seven platforms offer the Claude bash tool, the client tool that lets Claude request shell commands for an application to run. They are the Claude API, Amazon Bedrock, Amazon Bedrock (bedrock-runtime), Claude Platform on AWS, Claude Models on Google Cloud (Anthropic managed), Claude Models on Google Cloud (Google managed) and Microsoft Foundry. On each of them the tool is available through the Messages API.